**System prompt edits break the whole prompt cache**

Editing the system prompt mid-conversation on the Claude Messages API breaks the prompt cache for the entire request. In Anthropic's October 2026 test on Claude Fable 5.1, Claude Opus 5.5, Claude Sonnet 5.5 and Claude Haiku 5.5, adding 25 tokens to a 20,000-token system prompt read nothing from the cache and wrote all 101,000 tokens of the conversation. Position made no difference to that request: the front and the end of the system prompt gave the same result.